A solo general counsel has never bought contract-review software. She wonders what happens if Claude reaches a large pile of agreements during diligence and there is nowhere to send them.

The ai-tool-handoff skill in Anthropic's corporate-legal plugin starts by reading the "AI-assisted review" section of `~/.claude/plugins/config/claude-for-legal/corporate-legal/CLAUDE.md`. It looks for four things: the tool in use (Luminance, Kira or none), the clause types the tool is used for, the trust level (use as-is, spot-check or full re-review), and the handoff process, meaning who loads documents and who checks the results. If that file says no AI tool is used, the skill is a no-op: it does nothing, and everything goes directly through the diligence-issue-extraction skill. That is the path her agreements would take.